**The Suggested task card on the earlier Desktop layout**

The **Suggested task** card is how the earlier layout of the Claude Desktop Code tab presents work that Claude proposes outside your current task. The earlier layout is the one that shows the environment above the prompt box instead of under it. The card's main button carries a label such as **Send to cloud** or **Start with worktree**, and clicking it runs the work where the label says. A caret beside that button opens the other choices, including **Do it here**.